**Q: Getting `Couldn't start Claude Code on <host>` over SSH with Bedrock. The AWS folder has a space in its name. Related?**

It is. For Claude Desktop SSH remote sessions on Amazon Bedrock that use the host's AWS profile, each folder name in the path to the AWS files on the host may contain only letters, digits, and `. _ @ + = : ~ -`. A space isn't allowed, and any character outside that set gets the session refused with that message.

The rule holds whether you use `~/.aws` or a folder set with `inferenceBedrockAwsDir`, and it includes the home directory's path. Host-profile sign-in requires Claude Desktop 7.37095.0 or later and a Linux or macOS host.